**Is there an Anthropic course on using Claude Code, and how is it laid out?**

*I've been poking at Claude Code for a few weeks and would like something more structured than trial and error. Does Anthropic have a class for it, and what shape does it take?*

Claude Academy has a course named "Claude Code in action". Its lessons are grouped into four teaching sections, which appear in this order: "Steer the work", "Configure Claude", "Automate repeat work" and "Verify and share". After those four comes a fifth part, labeled "Quiz", which holds the course quiz. You can find "Claude Code in action" under Courses on Claude Academy, at academy.claude.com.